Working out which AI rules reach a company starts with geography: the locations of its customers, employees, data subjects and operations, and whether AI affects people there. Next comes the question of whether foreign AI regimes extend to the company's activity, which matters if it has people or customers outside its home jurisdiction. US state AI laws, sector regulation and contractual requirements complete the set. These five prompts make up the walk-through in Part 2, "Regulatory footprint," of the cold-start-interview skill in Anthropic's ai-governance-legal plugin (claude-for-legal repository).